**Q: I'm an Owner of our Claude Team org and I'm leaving the company. I can remove other people, so why not myself?**

Owners and Primary Owners can't remove themselves from a Claude Team or Enterprise organization. Another Owner or Primary Owner has to do it for you.

They follow the same steps as for any member: open Organization settings > Members, click the menu button to the right of your name, and select "Remove from team."

Since you're on a Team plan, mind the order if a cancellation is also planned. Once a Team plan is cancelled, the option to remove members from Organization settings > Members is no longer available.